The Individual Contributor License Agreement v2.2 of the claude-tag-plugins project applies to Contributions "present and future" that a Contributor submits to Anthropic. The agreement also binds Anthropic in return. Anthropic shall not use the Contributions in a way that is contrary to the public benefit, or in a way that is inconsistent with its bylaws in effect at the time of the Contribution.